**We didn't touch our LLM gateway config, but Claude Code started acting differently for half the team. How is that possible?**

Compare the Claude Code versions those developers are running. An LLM gateway, the service your organization places between Claude Code and the model provider, controls only part of what developers see. Some Claude Code behavior ships inside the installed version itself. When developers move to a new release, behavior across your deployment can change even though every gateway setting is the same as before. If half the team upgraded and half didn't, that difference alone could explain the split. To decide when such changes arrive, pin developers to a version you have tested with `requiredMaximumVersion`, or with `DISABLE_UPDATES` if you distribute Claude Code through your own channel.